A small logistics company runs its back-office work in Retool, and its lone developer, Priya, wants an AI agent to help her build apps there and handle upkeep. She opens the Claude marketplace to see whether anything connects the two.

She finds Retool listed as a plugin at claude.com/marketplace/plugins/retool. Its tagline reads "Build production apps and manage Retool with AI agents." That line names both halves of what she wants: building apps meant for production, and managing Retool itself.

The listing page has an "Add to Claude" link, which opens in a new tab. Below the description it names the plugin's tools, among them `retool_generate_react_app` on the building side and `retool_list_users` on the management side. Priya can read that list first and then follow the link.